**Choosing among the three parts of the WeInc plugin**

The WeInc plugin for Claude bundles three items: make-website, own-domain and put-page-online. The right one depends on what the user already has and what they are asking for.

*Is the user asking for a website?* Then make-website fits. It is intended for requests like "I need a landing page" or "build a site for my business", as well as "make me a website" and "a page for my event". By WeInc's own account, it produces a live-ready WeInc site in seconds.

*Is there already a page, an artifact or some HTML in the chat?* Then put-page-online is the match. Typical wording includes "publish this page", "host this", "put this online" and "give me a link to share this". It takes that exact page and saves it to WeInc.

*Does the user want the site at an address of their own?* That is the job of own-domain. It covers phrases such as "is this name available", "get a domain", "use my own domain" and "I want a proper link". WeInc's listing says users can check a domain and connect their own through the plugin.

The first two questions concern content: one starts from a request for a site, the other from something already present in the conversation. The third concerns only the address.